**From intent to code: a phrasebook for Claude requests in Rust**

Each entry starts from something you want to do and gives the expression for it in the `anthropic` crate, Anthropic's Rust SDK, which is in beta. The name `params` stands for a `MessageCreateParams` value and `client` for a `Client`.

**"Set an optional field."** Call the method named after the field. A system prompt is `params.system("Be brief.")`.

**"Construct a type that has several required fields."** Begin with `builder()` and end with `build()`. The usual Rust habit of listing fields between braces is closed off: struct literals of SDK types are rejected by the compiler.

**"Show Claude a screenshot and ask about it."** Put both blocks in one user turn, converting the image block with `.into()`:

```rust
MessageParam::user([
    ImageBlockParam::from_bytes(bytes, Base64ImageSourceMediaType::Png).into(),
    ContentBlockParam::text("What error does this dialog show?"),
])
```

**"Send a PDF."** Create the block with `DocumentBlockParam::from_pdf_bytes(bytes)`.

**"Base64-encode the file first."** Skip this step. For images and for PDFs alike, you supply plain bytes and the SDK encodes them.

**"Find out how many tokens my request has."** Convert the existing params and send them to the counting method:

```rust
client.messages().count_tokens(MessageCountTokensParams::from(&params))
```

There is no need to rebuild the messages for counting, since `MessageCountTokensParams::from` reads them from a borrowed `params`.